An agency operates social-media scheduling agents for a dozen brands and keeps a spreadsheet recording where each brand's secrets live. A developer wants an admin screen that can set up a new secrets container, show all of them, and open one.

In Claude Managed Agents those containers are vaults, which store credentials that Anthropic manages on the developer's behalf. Three endpoints match the three screen actions:

```
POST /v1/vaults              CreateVault
GET  /v1/vaults              ListVaults
GET  /v1/vaults/{vault_id}   GetVault
```

CreateVault makes a new vault, ListVaults returns the list, and GetVault returns the details of one. The Go SDK exposes them as `client.Beta.Vaults.New`, `List` and `Get`; Python and TypeScript use `client.beta.vaults.create`, `list` and `retrieve`. Since Managed Agents is in beta, a hand-written HTTP client includes `anthropic-beta: managed-agents-2026-04-01`.